A live-event captioning tool summarizes talks with fast mode on the Claude API, the `speed` request field that buys faster output from the same model. When a request is rate-limited with a 429, the code retries at standard speed. During busy sessions those retries are far slower to start than expected.

Two properties of fast mode need checking in its current documentation: how it is rate-limited, and whether fast and standard speed share cached prefixes, the prompt beginnings stored by prompt caching. If they do not share them, a fallback to standard speed on a 429 also meets a cold cache. The retry then reads its prompt as uncached input, which adds to the time to first token.

The application should plan for 429s before launch. The developer compares peak traffic with the rate limits and times the fallback path as well as the normal one.